**Keeping control of the output after upgrading to Claude Opus 5.6**

Suppose a developer switches to `claude-opus-5-6` and still wants a say in how replies look. That model gives a 400 error when `messages` ends with an `assistant` message, known as a prefill, so the conversation has to close on a `user` turn. What comes next depends on the desired result. A schema-following JSON reply calls for structured outputs. A different format, or a direct answer, can be requested in the `system` field, though the reply's opening isn't guaranteed that way. These are the Claude API's alternatives to a prefill.